**Beginner here, sorry if this is basic. Responses tell me why the model stopped, and my old Claude Haiku 3.5 script only checks for a couple of values. What do I add for Claude Haiku 5.5?**

Add two values: `refusal` and `model_context_window_exceeded`. The field you're describing is `stop_reason` in a Messages API response, and it reports why generation ended. Code written for Claude Haiku 3.5 or Claude Haiku 3 should handle both of these when it moves to Claude Haiku 5.5.

Look at your `max_tokens` branch too. Adaptive thinking is on for Claude Haiku 5.5 unless you turn it off, and thinking counts toward `max_tokens`, so a request with a small limit can stop with `stop_reason: "max_tokens"` before any text.